**My profile has folders I don't own and can't even read. Is the srt profile grant going to error out on them?**

It won't. Real Windows profiles contain directories the user does not own, the Windows Installer cache being one, and directories locked so tightly that their owner is denied reading. The Windows (alpha) profile read grant in Anthropic Sandbox Runtime (srt) works around such objects, and none of them causes it to fail or leaves it incomplete. It tells you what it did in its result and on the command line. You can also check with `getWindowsProfileReadStatus()` from the library, or with this command:

```
srt-win profile status
```